# Glossary of Bedrock migration terms for Claude Platform on AWS

These entries define the names that appear when code moves from Amazon Bedrock to Claude Platform on AWS, the offering that Anthropic operates and that you reach through an AWS account.

**`bedrock-mantle`.** Claude in Amazon Bedrock. It serves the Messages API at `/anthropic/v1/messages` on `bedrock-mantle.{region}.api.aws`. Its request bodies are already in Messages API format, so they need no rewrite. Its SigV4 service name and IAM action namespace are both `bedrock-mantle`.

**`bedrock-runtime`.** Claude on Amazon Bedrock. It exposes the InvokeModel and Converse APIs on `bedrock-runtime.{region}.amazonaws.com`. A migration from here includes rewriting request and response shapes into the Messages API format. The service name and IAM namespace are plain `bedrock`.

**`aws-external-anthropic`.** The identifier of Claude Platform on AWS. It is the first label of the base URL `aws-external-anthropic.{region}.api.aws`, where Claude API paths take the form `/v1/{endpoint}`. It is also the SigV4 service name and the IAM action namespace. Policies need two STS actions in addition.

**Model ID.** The string that selects a model. Claude Haiku 4.5 has three spellings:

| Integration | Claude Haiku 4.5 ID |
| --- | --- |
| Claude Platform on AWS | `claude-haiku-4-5` |
| `bedrock-mantle` | `anthropic.claude-haiku-4-5` |
| `bedrock-runtime` | `anthropic.claude-haiku-4-5-20251001-v1:0`, behind a `us.` or `global.` inference profile prefix |

**SSE.** Server-sent events, the streaming format of the Claude API. Claude Platform on AWS and `bedrock-mantle` both stream this way.

**AWS EventStream.** The streaming format of `bedrock-runtime`. It is replaced by SSE when an application leaves that integration for Claude Platform on AWS.